**Confirming that a Managed Agents rollback worked**

One way to verify a rollback is to take the tickets that regressed and run them again on the older agent version. In the Claude Cookbook tutorial on Managed Agents prompt versioning, published April 7, 2026 with `claude-sonnet-5-5` as the notebook default, billing accuracy had dropped to 2/5 on version 2. Sending the five billing tickets through sessions pinned to version 1 restored the earlier 4/5. The rerun called `triage(version=1, ticket=t)`, the tutorial's Python helper that routes a single ticket through a pinned version.

```python
rerun = [triage(version=1, ticket=t).get("team") for t in billing]
# billing tickets via version=1: 4/5 correct
```